`vaultID`, `displayName`, `sessionID` and `authorizationToken` are named arguments in the vault and GitHub repository calls of the PHP SDK for Claude Managed Agents (beta), and they are written in camelCase. Keys inside plain arrays such as `auth` and `resources` use snake_case instead: `mcp_server_url`, `access_token`, `mount_path` and `authorization_token`. A vault credential update contains both styles:

```php
$client->beta->vaults->credentials->update(
    $credential->id,
    vaultID: $vault->id, // named argument: camelCase
    auth: [
        'type' => 'mcp_oauth',
        'access_token' => 'xoxp-new-...', // array key: snake_case
        'expires_at' => '2026-05-15T00:00:00Z',
        'refresh' => ['refresh_token' => 'xoxe-1-new-...'],
    ],
);
```